A QA team generates huge synthetic product catalogs to load-test a warehouse system. Each catalog runs past 128K tokens, and the developer wants to know which models can write one in a single response before he adds them to a dropdown.

Output of up to 300k tokens is a beta capability of the Message Batches API, switched on with the `output-300k-2026-03-24` beta header. Nine models support it:

- **Opus:** Claude Opus 5.5, Claude Opus 5, Claude Opus 4.8, Claude Opus 4.7, Claude Opus 4.6
- **Sonnet:** Claude Sonnet 5.5, Claude Sonnet 5, Claude Sonnet 4.6
- **Haiku:** Claude Haiku 5.5

Claude Opus 5.6, Claude Sonnet 5.6 and Claude Fable 5.2 are not on that list, so the dropdown should stick to the nine. The higher limit is for batch jobs; for Claude Opus 4.8 and Claude Haiku 5.5, the synchronous Messages API limit is 128K.